**`index` of the `fallback` block in a stream**

The `fallback` block's `index` can repeat one already seen in a stream. This occurs on Claude API requests that combine server-side fallback with Resumable Messages (beta). When a block closes with `incomplete: true`, the client leaves it out, and the `fallback` block takes over that block's `index`. The refusing model's complete blocks remain in `content`. An incomplete block isn't kept there, so the application should also remove it from what it displays.